A bicycle retailer's workshop tool asks an agent for a brake-adjustment guide, and the job stops without any rework. The developer suspects a crash. Looking closer, she sees that she attached the checklist for stock spreadsheets, which demands price columns that a repair guide cannot have.

Claude Managed Agents (beta, header `managed-agents-2026-04-01`) reports this case explicitly. An outcome pairs a description with a rubric, which a grader applies to the deliverables. When the rubric does not apply to them, for example because the description and rubric contradict each other, `span.outcome_evaluation_end` carries `result` set to `failed`, and the session transitions to `idle`.

This differs from `needs_revision`, where the agent starts another iteration cycle. Her fix belongs in the definition: send a new `user.define_outcome` event whose `rubric` describes a repair guide, so that the description and criteria agree.